**What is this `x-should-retry: true` header? It came with a 503 while two of our jobs were updating access to the same plugin, and we're well under quota.**

You hit a concurrency behavior of the Claude Enterprise Plugins API that is separate from its rate limits. Installation settings control who can use an organization-owned plugin. When several writes to those settings arrive for the same plugin at the same time, some can be answered with `503` and `x-should-retry: true`.

A write refused that way is safe to send again after a second or two. To avoid the refusals, have your jobs send installation-setting writes for any one plugin one at a time, for example to:

```
POST /v1/organizations/plugins/{plugin_id}/installation_settings/{target}
```